**Q: How many kinds of browser tool call does the Claude Messages API define, and is there one type that covers them all?**

`BrowserToolUseBlock` is the umbrella type, a union of 31 tool use block types. The members include `BrowserNavigateToolUseBlock` and the blocks for the tab tools: `BrowserListTabsToolUseBlock` (`list_tabs`), `BrowserNewTabToolUseBlock` (`new_tab`), `BrowserSwitchTabToolUseBlock` (`switch_tab`) and `BrowserCloseTabToolUseBlock` (`close_tab`). The union also contains the reading tools' blocks: `BrowserReadPageToolUseBlock` (`read_page`), `BrowserGetPageTextToolUseBlock` (`get_page_text`), `BrowserReadConsoleToolUseBlock` (`read_console`) and `BrowserReadNetworkToolUseBlock` (`read_network`). Those nine are only part of the 31, so code that handles the union should expect other members too.